One audit loop in Python can walk an Anthropic organization's service accounts, federation issuers and federation rules, because the Claude Admin API gives all three the same methods: `create`, `list` and `archive`. The credential is also shared: an `org:admin` OAuth bearer token, which the default client reads from `ANTHROPIC_AUTH_TOKEN`. An API key is rejected. The accessors are `service_accounts`, `federation.issuers` and `federation.rules` under `client.beta.organization`, available in SDK releases from August 26, 2026 on.

```python
org = client.beta.organization
for resource in (org.service_accounts, org.federation.issuers, org.federation.rules):
    for item in resource.list():
        print(item)
```